**We're designing an MCP server and have some reference material that rarely changes but gets used constantly. Is that a good fit for resources?**

Yes, that matches one of the main cases. Resources in MCP (Model Context Protocol) let a server expose data that can be included directly in prompts without tool calls. They are particularly useful in three situations:

- The content is static or semi-static and is frequently referenced.
- You want to reduce the number of API calls.
- The content should be immediately available in the prompt context.

Your reference material fits the first case. Tools are the better option for dynamic operations, or when the AI should decide from the conversation context whether to access the information.